# Worked example: planning custom media with the Zoom Video SDK for Windows

A developer wants a Windows application to inject its own video and audio into a Zoom Video SDK session and to display other users' video. The plan draws on the API reference in the partner-built Zoom plugin of Anthropic's knowledge-work-plugins repository.

**Raw data at initialization.** The developer first reviews `ZoomVideoSDKInitParams`. Video, share and audio each have their own `ZoomVideoSDKRawDataMemoryMode` field, named `videoRawDataMemoryMode`, `shareRawDataMemoryMode` and `audioRawDataMemoryMode`. Indirect raw data access is controlled by the boolean `enableIndirectRawdata`. A `speakerTestFilePath` would go in the `ZoomVideoSDKExtendParams` structure that `extendParams` points to.

**Attaching custom objects.** `ZoomVideoSDKSessionContext` accepts four pointers. Each variable beginning with `my` below is the application's own object of the type in the comment.

```cpp
ZoomVideoSDKSessionContext context;
context.externalVideoSource = myVideoSource;  // IZoomVideoSDKVideoSource*
context.virtualAudioMic = myMic;              // IZoomVideoSDKVirtualAudioMic*
context.virtualAudioSpeaker = mySpeaker;      // IZoomVideoSDKVirtualAudioSpeaker*
context.preProcessor = myPreProcessor;        // IZoomVideoSDKVideoSourcePreProcessor*
```

**Reading capabilities and status.** In `VideoSourceCapability`, the developer finds `width`, `height` and `frame`, where `frame` means frames per second. Before subscribing to a user's video, the application checks `ZoomVideoSDKVideoStatus`: subscribing is safe when `isOn` is true, and a false `hasSource` means the user has no camera. The audio counterpart, `ZoomVideoSDKAudioStatus`, has `isMuted`, `isAudioConnected` and `audioType` (a `ZoomVideoSDKAudioType`).

**Display.** Remote users arrive in an `IVideoSDKVector`, the SDK's vector collection, and `IZoomVideoSDKCanvas` is the canvas for video and share. Listed beside the canvas are `IZoomVideoSDKShareAction`, a share action, and `IMonitorListBuilder`, a monitor list builder.